**New here. I start a few Claude Code background jobs and can't tell the rows apart. Can I choose my own labels?**

Yes, add `--name` when you start the session with `claude --bg`. The value becomes the session's display name in agent view, the screen opened with `claude agents` that lists your background sessions, and it replaces the auto-generated name:

```bash
claude --bg --name "flaky-test-fix" "investigate the flaky SettingsChangeDetector test"
```

Here `flaky-test-fix` is the display name, and the second quoted string is the prompt. The name also appears after the session's short ID in the output printed once the session is backgrounded. Agent view is in research preview, so its interface may change.